`inline-tools-2026-09-15` is the beta header for mid-conversation tool changes with Claude Fable 5.2 on the Claude API, Claude Platform on AWS, Claude Models on Google Cloud (Anthropic managed) and Microsoft Foundry. The feature moves tool additions and removals into a message with this role, so `tools` stays unedited:

```json
"role": "system"
```

A second header, `mid-conversation-tool-changes-2026-07-01`, works for changes that name a tool by reference, on the platforms that support it.